List Memory Versions, a beta endpoint of the Claude API on Amazon Bedrock, returns the version history of a memory store and can be called from curl as follows:

```bash
curl https://bedrock.$AWS_REGION.amazonaws.com/anthropic/v1/memory_stores/$MEMORY_STORE_ID/memory_versions \
    -H 'anthropic-version: 2026-10-21' \
    -H 'anthropic-beta: managed-agents-2026-04-01' \
    --aws-sigv4 "aws:amz:$AWS_REGION:bedrock" \
    --user "$AWS_ACCESS_KEY_ID:$AWS_SECRET_ACCESS_KEY" \
    -H "x-amz-security-token: $AWS_SESSION_TOKEN"
```

The command combines the regional URL, two Anthropic headers, AWS Signature Version 4 signing with an access key pair, and a header for the AWS session token. It sends a GET request with no query parameters.